"How much data should I expect per image?" asks Priya, who is planning a Windows app that adds visual effects to a designer's shared screen during client reviews. The screen-share guide for the Zoom Video SDK in the Zoom plugin (`anthropics/knowledge-work-plugins`) warns that raw share frames can be large, naming 1080p and 4K. Its advice is to process them efficiently or queue them for asynchronous processing, meaning the heavy work happens later and apart from the callback.

The warning sits inside `onRawDataFrameReceived`, the callback where each `YUVRawDataI420*` frame is delivered:

```cpp
// Share frames can be large (1080p, 4K)
// Process efficiently or queue for async processing
```

For Priya, that leaves two designs. She can keep her effect code fast enough to run on each frame as it arrives, or she can put frames in a queue and apply the effects asynchronously.